**Q: Does `OTEL_LOG_ASSISTANT_RESPONSES=0` strip everything Claude writes from the Claude Desktop on third-party (3P) telemetry export?**

It doesn't. The variable redacts model response text, so `assistant_response` events reach your OpenTelemetry collector with `<REDACTED>` in them, but it doesn't redact other text from Claude. Two examples show where such text still appears.

First, if `toolDetails` (tool input arguments) is listed in `otlpContentCapture`, a `tool_result` event holds the input that Claude wrote for the tool, whole or in part.

Second, some of Claude's text arrives as a prompt in a `user_prompt` event. A message that Claude sends from one Code session to another is one such case.